Marcus wants to test his document-answering pipeline before a meeting and needs to know how long a full check takes and whether he can watch it progress. The end-to-end evaluation in the Claude Cookbook guide "Retrieval augmented generation" (July 2, 2024) prints running accuracy along the way:

```
Processed 50/100 questions. Current Accuracy: 0.6800
```

In that recorded run, Claude 3 Haiku generated answers and Claude 3.5 Sonnet judged them, reaching 0.68 after 50 of 100 questions at roughly 4 to 5 seconds each. Marcus should expect different absolute values on current models. The guide also warns that the evaluations take a while, that a full run may hit rate limits depending on usage tier, and that skipping the full end-to-end eval conserves tokens.